A catering company's operations lead is comparing AI tools for her event staff. Every vendor calls its product a "teammate," and she wants a checklist for deciding whether the label is earned.

What she is looking for is a multiplayer agent, an AI agent that works with a whole team on a shared goal. The Claude Academy course Building Effective Human-Agent Teams names three key capabilities of such an agent:

1. Its own identity and credentials. The agent operates as itself, not as an extension of one user.
2. Shared memory. This memory grows from every person who works with the agent.
3. Shared context. What the team shares keeps the agent current.

She can write those three capabilities at the top of her comparison sheet and check each candidate tool against identity and credentials, memory, and context in turn.